**Our team uses Microsoft Foundry hosted on Azure. Which Claude models there can respond with no up-front reasoning?**

The feature you want is turning off thinking, which you set with `thinking.type` on the Messages API. Microsoft Foundry (hosted on Azure) offers it for six models: Claude Opus 5, Claude Opus 4.8, Claude Sonnet 5.5, Claude Sonnet 5, Claude Haiku 5.5 and Claude Haiku 4.5.

Three of these carry an effort ceiling of `high` or lower. Claude Opus 5 and Claude Haiku 5.5 take `disabled` under that limit, and Claude Sonnet 5.5 takes `between_tools`. Don't rely on the list for Microsoft Foundry (hosted on Anthropic), which also includes Claude Opus 4.7, Opus 4.6, Opus 4.5 and Sonnet 4.6.